An hour after registering her bookkeeping assistant with Anthropic, a developer asks a friendly accountant to try connecting his firm so that it pays for its own AI usage. He can't link it, although she believes the configuration is right.

The app's status is the first thing to check. A new OAuth app for Linked billing, the beta Claude API feature where customers pay for a product's Claude usage through their own Claude organization, starts in testing. Until the app is live, the only people who can link it are those on its **Test users** list.

For this trial, the accountant needs to be on that list. Linking by people outside the list requires publishing the app so that it is live.